A client receiving notifications over a `subscriptions/listen` stream in the Model Context Protocol (MCP) 2026-07-28 needs a way to match each one to the subscription request that started it. Notifications are one-way messages and carry no JSON-RPC ID, so the link travels in the `_meta` metadata field. On notifications sent through such a stream, adding this link is mandatory (MUST) for the server, and the key it uses is `io.modelcontextprotocol/subscriptionId`.